Rafael's company already has a telemetry collector, and he wants his invoice-processing agent to appear there next to every other service. The agent is self-hosted on the Claude Agent SDK, which can export three OpenTelemetry signals over OTLP: traces, metrics and logs. He adds these variables to the container's environment:

```bash
CLAUDE_CODE_ENABLE_TELEMETRY=1
CLAUDE_CODE_ENHANCED_TELEMETRY_BETA=1
OTEL_TRACES_EXPORTER=otlp
OTEL_METRICS_EXPORTER=otlp
OTEL_LOGS_EXPORTER=otlp
OTEL_EXPORTER_OTLP_PROTOCOL=http/protobuf
OTEL_EXPORTER_OTLP_ENDPOINT=http://collector.example.com:4318
```

The last value is an example, so Rafael swaps in his own collector's address. With these set at the container or orchestrator level, his `query()` calls send spans, metrics and log events to the collector.

A colleague running a different agent wants only metrics and logs. She can omit `CLAUDE_CODE_ENHANCED_TELEMETRY_BETA`, since that variable is required for traces alone. In both setups, prompt text and tool inputs stay out of the exports by default.